Translating a full product catalog takes a localization agency's `translate_catalog` tool about ten minutes. The agency's agent also lets Claude write code that calls its quick glossary tools, and the developer wants the catalog job kept out of that code so it can always be answered with "still working."

The setting that controls this on the Claude Messages API is the tool's `allowed_callers` field. A call from Claude's code, made through programmatic tool calling, can't be async and needs a final result within about 4 minutes. A direct call can be async. In the definition of `translate_catalog`, either leave the field out or set it as follows:

```json
"allowed_callers": ["direct"]
```

Claude then calls the tool itself. The application replies with a `tool_result` whose `status` is `"running"` and sends a second result for the same call when the translation finishes. The request must also declare the wait tool in `tools`.